# Worked Example: One Brand, Three Ad Platforms, One Claude Plugin

Consider a marketer whose company advertises on LinkedIn, Pinterest and Snapchat. She uses Windsor.ai for Social Ads, the plugin made by Windsor.ai that lets users create, change and report on paid social campaigns from Claude. Besides her three platforms, it covers Meta Ads (Facebook and Instagram) and TikTok Ads.

Her first task is setup. The `social-ads-get-started` skill exists for this stage: it takes her through signing in to the Windsor.ai social ads MCP (Model Context Protocol) server and connecting her LinkedIn Ads, Pinterest Ads and Snapchat Ads accounts, with the aim of reaching a first answer. Should an account later need reconnecting, the same skill covers that.

She then has three questions, each matching a platform skill.

- "How many leads did LinkedIn bring in?" falls to `linkedin-ads`, which handles spend, impressions, clicks, CTR (click-through rate), CPC (cost per click), conversions and leads.
- "How many checkouts came from Pinterest?" is a matter for `pinterest-ads`. Its metrics include checkouts, conversions, reach, frequency and CPM (cost per thousand impressions).
- "What is the swipe-up rate on Snapchat?" goes to `snapchat-ads`, which also covers swipes, video views and purchases.

Her last concern is the budget. She runs:

```
/pacing
```

The command lists month-to-date ad spend against budget for each of her connected accounts and points out any that are projected to over-spend or under-spend.